**Pairing session: "Where is the nil check?" in the Anthropic Go SDK**

Priya was new to the Anthropic Go SDK and had decoded this payload into the illustrative response struct `Animal`, which has a string `Name` and the ints `Owners` and `Age`:

```go
raw := `{"owners": 1, "name": null}`

var res Animal
json.Unmarshal([]byte(raw), &res)
```

"I wanted to write `if res.Name != nil`," she said, "but `Name` is just a string."

Marco nodded. "Response fields in this SDK are ordinary values, with no pointers and no wrapper types. Print them."

She got `1` for `res.Owners`, `""` for `res.Name` and `0` for `res.Age`. "So the null became an empty string, and the age that never arrived became zero. How would I know an animal isn't really zero years old?"

"Ask the metadata. Every response struct carries a field called `JSON`, tagged `json:"-"`, with one `respjson.Field` for each property and an `ExtraFields map[string]respjson.Field`. Call `res.JSON.Age.Valid()`."

It returned false, and so did `res.JSON.Name.Valid()`, while `res.JSON.Owners.Valid()` was true.

"Both false," Priya said, "although one was null and the other was absent."

"A value that failed to unmarshal would be false as well. When the reason matters, use the other method, `.Raw()`, which returns the raw JSON."

```go
switch res.JSON.Name.Raw() {
case respjson.Null: // "null"
	fmt.Println("name was sent as null")
case respjson.Omitted: // ""
	fmt.Println("name was left out")
}
```

The switch took the first branch. Swapping in `res.JSON.Age.Raw()` took the second, and `res.JSON.Owners.Raw()` returned `"1"`.